A procurement manager at a media company is reviewing a proposal to let Claude select models for staff. She goes looking for the fee that the selection step adds, so she can put it in the budget.

No such fee exists. With Auto, the model router in unified Claude that is in beta for Enterprise plan organizations, chats are billed at the normal price of the model Auto picks, with no added charge for the router itself. A chat routed to Haiku 5.5 is billed at Haiku 5.5's normal price, and the same holds for Sonnet 5.5 and Opus 5.5. Spend can still move with the company's mix of work. It goes up when Auto picks a larger model than someone would normally use, and down when Auto picks a smaller one.